An AI system is recorded with the tier `high_risk`, plus the matching area and subsection, when its use falls in one of eight EU AI Act Annex III areas. Those areas are biometric identification and categorization; critical infrastructure; education and vocational training; employment, worker management and self-employment access; essential private and public services; law enforcement; migration, asylum and border control; and the administration of justice and democratic processes. The rule and the list come from `/ai-inventory`, a skill in the ai-governance-legal plugin, which marks its summary for verification against the current Act.